**Q: What scripts come with instrument-data-to-allotrope?**

Four Python scripts sit in the `scripts/` folder of this skill, which is part of the bio-research plugin in Anthropic's knowledge-work-plugins GitHub repository and converts lab instrument files to Allotrope Simple Model (ASM) format.

- `convert_to_asm.py` is the main conversion script.
- `flatten_asm.py` converts ASM to a 2D CSV.
- `export_parser.py` generates standalone parser code.
- `validate_asm.py` validates the quality of ASM output.

As an example of invocation, the skill runs the validator on a converted file like this:

```bash
python scripts/validate_asm.py output.json
```